To review calls that have already happened, an AI assistant has three tools available: `inkbox_calls_list`, `inkbox_call_get` and `inkbox_call_transcript_list`. A fourth tool, `inkbox_channel_status_get`, appears beside them in the same tool list. All four belong to Inkbox, a Claude marketplace connector in which call access is read-only and voice is not included.